To get AI help in the place where its conversations already take place, Firecrawl's team tags Claude into its Slack threads. The agent that responds takes in the entire thread, then writes its work into the same conversation so that teammates can follow along and redirect it. That agent is Claude Tag, which Anthropic offers for team channels.